**Worked example: from 360p to two 720p streams in a Zoom Video SDK app**

Suppose a web app renders Zoom Video SDK video in a 1000×560 container and the picture stays at 360p. The example follows the HD video resolution guide in the partner-built Zoom plugin for Claude.

The guide names two causes for video stuck at 360p: a container that is too small, fixed by resizing it to at least 1280×720, and missing SharedArrayBuffer headers, fixed by adding the COOP/COEP (cross-origin isolation) headers. A 1000×560 container fits the first cause.

The guide's `resize` listener agrees. It reads the container's `getBoundingClientRect()` and calls `stream.attachVideo(userId, quality)` with `VideoQuality.Video_1080P` at 1920×1080 or more, `VideoQuality.Video_720P` at 1280×720 or more, and `VideoQuality.Video_360P` otherwise. This container lands in the last branch.

The developer applies the guide's sizing helper:

```javascript
function ensureHDContainer(container, targetResolution = 720) {
  const minWidth = targetResolution === 1080 ? 1920 : 1280;
  const minHeight = targetResolution === 1080 ? 1080 : 720;
  
  container.style.minWidth = `${minWidth}px`;
  container.style.minHeight = `${minHeight}px`;
  container.style.aspectRatio = '16/9';
}

ensureHDContainer(document.getElementById('zoom-container'));
```

At the default target of 720, the minimums become 1280×720 px. Passing 1080 would have set 1920×1080 px.

Next, the app requests three participants at 720p, while the Video SDK allows only two concurrent 720p streams. The guide guards the call with a counter, `current720pCount`, that starts at 0:

```javascript
if (quality === VideoQuality.Video_720P) {
  if (current720pCount >= MAX_720P_STREAMS) {
    console.warn('Max 720p streams reached, using 360p');
    quality = VideoQuality.Video_360P;
  } else {
    current720pCount++;
  }
}

await stream.attachVideo(userId, quality);
```

With `MAX_720P_STREAMS = 2`, the first two requests stay at 720p and the third is attached at 360p.